**`anthropic.apiKey` outranks `ANTHROPIC_API_KEY`**

`anthropic.apiKey` is the Java system property that holds an API key for the Anthropic Java SDK, and it wins whenever `ANTHROPIC_API_KEY` is also set. The same ranking applies to the other pairs: `anthropic.authToken` beats `ANTHROPIC_AUTH_TOKEN`, and `anthropic.baseUrl` beats `ANTHROPIC_BASE_URL`. Higher precedence does not make the property the better place for a secret. Setting a credential with the `-D` flag puts it on the command line, which other users of the same computer might be able to read, so a credential set outside your code belongs in the environment variable.